Sending one Claude Messages API request from one workspace and its follow-up from another prevents the two from being compared for prompt cache misses. Stored fingerprints are scoped to an organization and workspace, so a `previous_message_id` taken from a different one finds no match. Cache diagnostics reports the outcome as `previous_message_not_found`. Keeping both requests in a single organization and workspace satisfies this condition of the feature.